**Q: My understanding is that even once Claude writes our specs, security and privacy policy only gets considered afterward in separate assessments. Is that what Anthropic suggests?**

Only at the first maturity level. Anthropic's article "The path to an AI-native SDLC" describes the Design stage's Crawl level as an engineer producing a design doc with Claude, while security, compliance and privacy impact assessments remain separate. Walk, the next level, changes that. Once intent.md, the file stating what to build, has been accepted, Claude treats it as the trigger to write a single spec.md covering both requirements and design. While writing the spec, Claude applies policies that the security, compliance and privacy teams maintain.